An admin who can't select the **Enterprise Frontier Safeguards** card for an existing workspace in the Claude Console should look at whether that workspace is on **Legacy ZDR** (Legacy Zero Data Retention). Existing workspaces on that arrangement can't take the card. On Claude Models on Google Cloud (Anthropic managed), where Enterprise Frontier Safeguards is in beta, the way forward is to create a fresh workspace and choose the card while creating it.